The AWS CDK stack in anthropics/riv2025-long-horizon-coding-agent-demo covers security in three areas, as its infrastructure README describes them. It creates two IAM roles with least privilege, a task execution role and a task role. It stores the Anthropic API key in AWS Secrets Manager. For networking, it uses the existing default VPC together with security groups. The repository is archived, and its main README advises reviewing the IAM policies against one's own threat model before deploying to an account that holds real workloads or data.